Refunds above a certain size need a manager's sign-off at an online furniture store. Its support agent on `claude-opus-5-5` calls `request_approval`, which can take minutes, and it also has an `issue_refund` tool. The developer trusts Claude to hold the refund until the manager replies.

She answers the approval call through async tools on the Claude Messages API (Claude Opus 4.8 and newer), with a `tool_result` whose `status` is `"running"` and the decision sent later. Claude keeps working while that call runs, so it can call a risky tool, such as a payment or a deploy, before an approval or a check has passed. Safe handling of tool output matters most for tools like these. The requirement belongs in her own code: the handler for `issue_refund` verifies that approval was granted before it moves any money, and it doesn't rely on Claude's reading of a tool result.